**Briefing: "Evaluating and improving Replit Agent at scale"**

*Event and speakers.* The session took place at Code with Claude, Anthropic's event, in San Francisco. Michele Catasta, President & Head of AI at Replit, gave the talk, and Hannah Moran of Anthropic joined him. Anthropic's page for the session offers a recording.

*The problem it addressed.* An eval, short for evaluation, is a test that measures how well a model or an AI product performs a task. The session's description opens with a claim about these tests: most teams shipping AI products can't build evals that predict how a model will actually perform in production. The difficulty it names is one of prediction, the gap between what an eval reports and what happens once the model is running in a live product.

*Catasta's part.* Catasta shared how his team at Replit closed that gap. The tool he presented for doing so was ViBench, a benchmark from his team.

*Moran's part.* Moran contributed from Anthropic's side. Her subject was the difference between two kinds of eval: those that look rigorous, and those that actually help teams adopt new models with confidence.

*How the two parts relate.* Both speakers dealt with whether an eval is useful in practice. Catasta approached it through one company's work on Replit Agent, while Moran addressed what makes an eval helpful to a team that is taking up a new model.